**Q: People keep my Claude hillclimb dashboard open during long runs. How should it evolve as rounds complete?**

Regenerate the same file. A custom eval or hillclimb page remains one `.html` for the whole run, and its build script rewrites it in place each time a step or round finishes. Producing a fresh file per step is the thing to avoid.

When a rebuild includes a round that is still running, label that round `N/M cases`, for example `12/40 cases`, so that readers can tell its numbers are partial.

As rounds accumulate, keep the page manageable by collapsing anything long by default.